An accountant wants Claude to tidy a folder of invoices and look up a few exchange rates online. She hesitates, picturing commands running loose on her laptop and touching unrelated folders.

Her firm uses Claude Desktop on third-party (3P), the deployment mode in which model inference goes through a provider the organization configures. Its code execution sandbox is a local virtual machine (VM), identical to the one in standard Claude Desktop. In tasks, three limits apply. Shell commands run in a hardened VM. File access is scoped to the allowed folders. Web fetches are scoped to the egress allowlist, the list of permitted outbound destinations.

For her job to work, the invoice folder needs to be among the allowed folders, and the exchange rate site needs to be on the allowlist. These limits describe tasks. Sandbox and file access in Code sessions are documented separately.